Sprint planning at a two-person plant-identification startup includes a card titled "pull chats and files through an admin endpoint." The startup uses the Claude API from a single Claude Console organization with nothing above it.

The card can't be built as written. Chats and files are content endpoints of the Compliance API, and they require scopes that only a Compliance Access Key can carry. A standalone Claude Console organization, one with no parent organization, cannot create a Compliance Access Key. The content endpoints are therefore not available to this startup.

What may remain open is the Activity Feed, which records who did what and when but no prompt text or model responses. If the organization is eligible, an organization admin enables the Compliance API and then creates a Console Admin API key, which carries `read:compliance_activities` only when created while the Compliance API is enabled.